By Friday, Ivan has three open problems with the tool he is packaging for Claude Desktop. The packing command does something that looks like a bug, he is unsure what the protocol expects of his server, and he has a general question about the desktop app itself. He was about to paste all three into one post.

They belong in three places. His package is an MCP Bundle (`.mcpb`), a zip archive with a local MCP server and a `manifest.json`, and help is divided by topic:

- Bug reports and feature requests for MCPB go to the GitHub issues of `modelcontextprotocol/mcpb`.
- MCP protocol questions go to the MCP specification repo, `modelcontextprotocol/modelcontextprotocol`.
- General Claude Desktop support comes from Claude support at support.claude.com.

Ivan files the `mcpb pack` problem as an MCPB issue and sends the other two questions to their own channels.